**Skipping the request for full control of the screen**

During background computer use in the Claude Code CLI, a task sometimes needs the whole screen. Claude then asks your permission to take full control, and it skips the question only if your previous approval is still in effect. To stop being asked, open the configuration menu:

```text
/config
```

Then switch **How Claude uses the apps you allow** to **Full control**. Background work, where this request arises, requires Claude Code v2.1.340 or later on macOS 15 or later. Team and Enterprise plans have computer use as a public beta, and Pro, Max, and Ultra plans include it.